For U.S. public sector security teams that want to use Claude for cyber defense, Anthropic announced an option on November 30, 2026: once verified, those teams can use three models through Amazon Bedrock in AWS GovCloud (US). The offer applies only to verified teams. The models it covers are Claude Mythos 5.2, Claude Opus 5.5 and Claude Sonnet 5.5.